A paralegal who has just installed the Regulatory Counsel Plugin (regulatory-legal) from Anthropic's claude-for-legal GitHub repository notices a skill folder called gap-surfacer. She wonders why there is no command for running it herself.

The answer is in the skill's frontmatter:

```yaml
name: gap-surfacer
user-invocable: false
```

Gap-surfacer is a reference framework rather than a command. It holds the shared gap- and comment-tracker rules behind two commands she can run, `/regulatory-legal:gaps` and `/regulatory-legal:comments`. The gaps skill and the comments skill each load gap-surfacer before they do substantive work. To put its tracking rules to use, she runs one of those two commands, and the framework is loaded for her.